**Mapping time columns for Claude Academy enrollments. Which top-level timestamps exist, what zone, and what sets each?**

An enrollment from the Admin API has three, all in UTC:

```json
"created_at": "2026-10-03T16:20:00Z",
"updated_at": "2026-10-04T09:12:30.500000Z",
"badge_issued_at": null
```

`created_at` is when the member first enrolled. An enrollment that came from Skilljar, the former course site, has the date from there. `updated_at` is whichever of these is latest: when Claude Academy recorded the enrollment, when its status or badge last changed, or when the member moved it to your organization. `badge_issued_at` is when the member got the course's badge, and it is `null` if they don't have it, so make that column nullable.